**The noise gap, and how to read a result against it**

The noise in a Claude API latency test is the gap between two runs of the current setup on the project's eval (its quality test tasks). It serves as the yardstick for any change. When the changed setup differs from the current one by less than that gap, the finding is "can't tell". That verdict is a legitimate result, and it differs from "no change": an effect may exist that the measurement could not resolve.